A customer-support agent rewrote its saved note on shipping times and made it wrong. The developer wants yesterday's wording back and is searching for an undo call.

Claude Managed Agents memory stores (beta), which persist notes called memories across sessions, offer no dedicated restore endpoint. Rolling back takes two steps: retrieve the memory version you want, meaning the immutable snapshot recorded at an earlier change, then write its `content` back with an update. In the Python SDK, `version_id` identifies that snapshot, `mem` the memory and `store` its store:

```python
version = client.beta.memory_stores.memory_versions.retrieve(
    version_id, memory_store_id=store.id
)
client.beta.memory_stores.memories.update(
    mem.id, memory_store_id=store.id, content=version.content
)
```

When the parent memory has been deleted, use `client.beta.memory_stores.memories.create()` with a `path` and the old content instead. That works only while the version is retained, and past versions might be deleted after 30 days.